A crossword-construction tool relies on the Claude API to condense long sessions once they reach a set size, and afterward puts the last few grid discussions back unchanged. It runs on a model with preserved thinking, and the saved turns include Claude's thinking blocks. The developer wonders whether those blocks can go back in too.

They do not carry over. With compaction at a token threshold (beta), recent turns can be reinserted after a pause, but on models with preserved thinking they do not keep their thinking. Two fixes exist. The tool can strip the thinking from the turns it reinserts, or it can let the API drop it with this setting:

```
prefix_mismatch_behavior: "drop_block"
```

If the thinking in recent turns has to survive, compaction on demand (also beta) keeps it under certain conditions.